On a trip outside the US, a scheduled task in Claude that you approved earlier continues to sign in to its website, even though your list of stored logins is hidden and can't be managed until you return. You have two ways to halt it from abroad: delete the scheduled task, or use "Log out of all devices" in Settings > Account. This behavior comes from the US-only availability of Claude's saved logins, a beta with a gradual rollout to Pro, Max, and Ultra plans.